**Keeping sandboxed shell commands out of added plugin folders**

Sandboxed shell commands are not allowed to write to plugin folders that a TypeScript Agent SDK application adds mid-session. To enforce this when sandboxing is on, Claude Code rebuilds the sandbox configuration as part of handling `addPlugins` in `reloadPlugins()` (Agent SDK v0.3.301 and Claude Code v2.1.301 onward). That rebuild can fail, in which case you should check whether the sandbox settings are still a valid configuration. The failure shows up as a rejection reading `the sandbox could not be rebuilt to keep shell commands out of this folder`.